# Screen, browser and batched actions in the macOS computer-use quickstart

Chaining several predictable actions into a single turn is possible in the claude-quickstarts computer-use-best-practices project through the tools `computer_batch` and `browser_batch`, which are implemented in `computer_use/tools/batch.py`. Web browsing uses Playwright with headless Chromium and lives in `browser.py` in the same directory. Control of the screen relies on pyautogui and includes zoom and key aliasing, and its code is in `computer.py`.